A 6.8 against a 6.7, built from inputs good to one decimal place, is a gap smaller than the scoring can support. In a trade study like that, the two options are within noise, and declaring a winner on the totals would be false. The Claude for Manufacturing plugin's trade-study-report skill directs Claude to state the closeness outright; its sample wording calls the result not distinguishable and rests the recommendation on a stated reason beyond the score.